**JupiterOne connector for Claude**

The JupiterOne connector is listed in the Claude marketplace. It lets users ask questions about their JupiterOne agentic security and IT asset graph, and it lets them manage alerts, rules and dashboards. Both kinds of work are done in natural language. The graph in question is JupiterOne's queryable map of cloud resources, identities, devices, vulnerabilities and the relationships between them.